**`workspaceID` and `requestOptions` in PHP Models methods**

`workspaceID` and `requestOptions` are parameters of `$client->models->retrieve()` and `$client->models->list()` in the Claude PHP SDK. In the release for API version `2026-10-21`, each sits one position earlier in both signatures, because the `betas` parameter was removed from these non-beta methods. The shift matters to calls that pass arguments by position, which must be adjusted to the new order. A call that still needs beta headers moves to `$client->beta->models`.